**What happens to live sessions when a Claude Tag Bundle is detached?**

*We run access changes from a pipeline. If a session is mid-flight in a Slack channel when we detach, does everything from the Bundle drop at once?*

Don't count on that. On detach, Claude Tag does notify the running sessions in the affected channel or workspace that their access changed. Those same sessions, however, might hold on to the Bundle's plugins and its instructions. So the notification isn't a guarantee that a session in progress has shed everything the Bundle supplied.

For context, a Bundle is a named set of access (connectors, repositories, plugins, credentials, domains) with optional instructions for Claude. Detaching is done through the Claude Tag API, which is in beta and limited to Claude Enterprise organizations.